"How to prepare for AI-driven code modernization projects," an Anthropic article by Jonah Ezekiel and Lexie Tonelli dated September 23, 2026, lists five security and compliance prerequisites. Claude Code needs a model access path approved for source code. The agentic workflow gets least-privilege access: it writes only to modernization branches and holds no production credentials. Secrets and PII are scrubbed or masked from the modernization branch. Every change is traceable, with its PR linked to an agent transcript and to certificate evidence, the certificate being the conditions a change must meet to count as correct. New dependencies undergo license and vulnerability checks.